**Q: Where can a client read the effort level a session is really using?**

Look at the init message. Version 0.3.234 of the Claude Agent SDK for TypeScript gave `SDKSystemMessage` (the `system`/`init` message) an optional `effort` field. It holds the session's applied effort level, or `null` when no effort level is sent. The field is set on Remote Control bridge init frames.

Because it is optional, your client should handle three cases: a level is present, the value is `null`, or the field is absent. Don't merge the last two. `null` tells you that no effort level is sent, while a missing field means that the frame didn't report one.